A concert ticketing company writes its backend in TypeScript. Its agent must start a seat-map rebuild that takes minutes and let Claude carry on in the meantime, which is what async tools on the Claude Messages API are for. The developer has seen only Python examples.

The docs tutorial "Build an async tool loop" has its program in Python, TypeScript, C#, Go, Java, PHP, Ruby and Rust. For a language other than Python, add a parameter to the tutorial's URL:

```
?sdk_languages=typescript
```

The other values are `csharp`, `go`, `java`, `php`, `ruby` and `rust`. The program comes in five parts that go in one file, in order.

It's a starting point with gaps, including progress updates, later user messages, recovery after retries run out, and server tool cases. Answering your own tools' errors with a `failed` result is also left to you.